**The fallback credit case of `resumption_token_required`**

`resumption_token_required` has a cause in which the fix is not to add a token. It occurs when a request holds a fallback credit token but no resumption token. Because a fallback credit token comes from a request that didn't use Resumable Messages, the retry has to be sent without `resumption` as well. The code is part of the Resumable Messages beta on Claude Platform and arrives in a 400 `invalid_request_error` response.